**Q: I've been poking around Anthropic's k12-lesson-differentiation skill, trying to understand how it works. What is Claude supposed to read right before it starts building the teacher plan and tier sheets?**

Two reference files, in a fixed order. The skill tells Claude to read `references/output.md` first and in full, because it holds the hard requirements for every document's content. After that comes `references/differentiation-json.md`, which Claude reads before writing `differentiation.json`, the common baseline from which the teacher plan and three tier documents are made. Both paths are relative to the folder holding the skill's SKILL.md file in the anthropics/k12-teacher-skills repository. This reading opens Step 5, the skill's output step.